**Templates in the listener-creator skill**

The listener-creator skill belongs to the email-agent demo in Anthropic's claude-agent-sdk-demos repository, where it guides Claude in writing TypeScript listeners that react to email events. It points to four template files for common patterns. `templates/ai-classifier.ts` performs AI-powered email classification and is the one marked as recommended. `templates/urgent-watcher.ts` does AI-based urgent email detection. `templates/auto-archive.ts` automatically archives newsletters. `templates/package-tracker.ts` handles package tracking with status extraction.